**Authentication options for a custom MCP server in Claude Tag**

Claude Tag has three ways for Claude to authenticate to a custom MCP server:

* **Sign in**: an admin signs in to the server one time, and Claude then acts as that account.
* **Fixed headers**: nobody signs in, and Claude sends an API key or token in a request header.
* **Plugin and credential**: a plugin declares the server, while a custom connector stores a credential of another type, such as **OAuth 2.0 client credentials**.